Up to 28 days after a request is sent: that is how long a Claude Platform customer's own bucket holds the encrypted prompts, responses, and model reasoning from the request when the workspace uses the Enterprise Frontier Safeguards beta. Anthropic names this encrypted material Sealed Safety Data. The span of up to 28 days is its retention period on Claude Platform.